When async tools are part of a Claude Managed Agents session, a refusal isn't always reported just once. The `session.status_idle` event announces that a safety classifier declined a turn, and idle events that come afterward can carry that same refusal again. Code that reacts to refusals, such as a handler that posts a message to a team chat, shouldn't assume that every idle event bearing `refusal` in `stop_reason.type` or `stop_details.type` describes a new decline.